**We haven't hooked up any of our support tools yet. I assume Anthropic's Customer Support plugin is useless until we do?**

That assumption is mistaken. The plugin's README recommends connecting a support platform, a knowledge base and communication tools for the best experience, but without them you can still use it by providing customer context manually.

When you are ready to sort out connections, open the plugin's CONNECTORS.md file. It is the place to check unfamiliar placeholders, to see which tools are connected, and to find alternative tools in each category if your team uses something other than the included options, such as Intercom for the support platform or Slack for chat.